**Refusing a push to main in Claude Code**

A team that wants pull requests instead of direct pushes can have Claude Code refuse the tool call before it executes. The refusal comes from a hook on PreToolUse, the event that precedes each tool call. The hook prints the following JSON and exits with code 0:

```json
{"hookSpecificOutput": {"hookEventName": "PreToolUse", "permissionDecision": "deny", "permissionDecisionReason": "Don't push to main. Open a pull request instead."}}
```

The value that stops the call is `deny` in `permissionDecision`, and all three fields sit inside `hookSpecificOutput`.